A master's student has both datasets ready: a slide of spatial spots and an annotated single-cell file. He assumed he could hand both to the deconvolution model at once, and he cannot see where the single-cell file goes.

It goes into a separate model that is trained first. In scvi-tools, CondSCVI (conditional scVI) is the reference model for DestVI, the method that estimates cell type proportions per spot. The scvi-tools skill in Anthropic's bio-research plugin lists CondSCVI as required for the DestVI workflow. He trains it on the single-cell reference, and DestVI is then built from the trained model and trained on the spatial data. With both AnnData objects already registered through `setup_anndata`, the order is:

```python
sc_model = scvi.model.CondSCVI(
    adata_sc,
    n_latent=20
)
sc_model.train(max_epochs=200)

spatial_model = scvi.model.DestVI.from_rna_model(
    adata_spatial,
    sc_model
)
spatial_model.train(max_epochs=500)
```